**The `betas` parameter after a computer use upgrade**

`betas` is how Anthropic's SDKs pass a beta header, and the earlier computer use tool versions needed it on every request. It is spelled `Betas` in C# and Go, `.addBeta()` in Java and `.add_beta()` in Rust. Migrating to `computer_toolset_20260801` removes it, and the Messages API call moves from the beta namespace to the standard client. Raw HTTP requests drop whichever of these header lines they were sending:

```
anthropic-beta: computer-use-2025-11-24
anthropic-beta: computer-use-2025-01-24
```